HIPAA readiness is one of two data handling statuses listed for token counting on Claude Platform, and the feature is marked "Eligible" for it. Token counting estimates the input tokens in a message before that message is sent to Claude, and the HIPAA status applies to the `/v1/messages/count_tokens` endpoint. The other listed status is zero data retention, for which token counting is also eligible, with restrictions on Covered Models.